**`workflow_run.created` with no status event after it**

`workflow_run.created` is the first of four event types that give the state of a workflow run (one execution of an agent-written program that runs many agents) in Claude Managed Agents, a beta feature. The other three are `workflow_run.status_running`, `workflow_run.status_idle`, and `workflow_run.status_ended`. When a run has been created but no status event has followed, it hasn't started running. These events have one blind spot: a run that paused after an interrupt might still appear to be running.